Measurement, in the Intuition Pumps framework of the Bio-Research plugin's scientific-problem-selection skill from Anthropic, is a category of research advance with a Logic side and a Technology side. Measurement Logic covers novel applications of existing measurement tools, for example using tissue clearing to study liver fibrosis. Measurement Technology covers new measurement capabilities, for example developing tissue-clearing techniques or super-resolution microscopy.